**Do I need a particular Claude model or a separate beta flag to let an agent call an MCP server as itself?**

No particular model is needed. Workload authorization grants are in beta on every model, and they are offered through the Managed Agents API on the Claude API. An agent on `claude-sonnet-5` and an agent on `claude-opus-5` have the same beta status for this feature.

The required beta header is `managed-agents-2026-04-01`. In a cURL request that creates a `wag` credential, the header line is:

```bash
-H "anthropic-beta: managed-agents-2026-04-01"
```

The header alone isn't enough. The feature is available by request, so your organization has to request access as well.